Ana wrote a cleanup script for records of Claude's test runs in Slack. It treats "not found" as "already gone" and skips past server errors. Both shortcuts are unsafe.

Her script calls the Compliance API's beta endpoint that deletes Claude Tag sessions, the stored records of Claude's Slack work, which is available on the Enterprise plan with the Compliance API enabled. A `200` response confirms a deletion, and these two responses don't. A `404` means that the call deleted nothing and the session can still exist, so Ana should check the session ID and check that her Compliance Access Key covers the session's organization. A `503` means that the session might not be deleted. In that case the script should read the response's `x-should-retry` header and send the request again if its value is `true`.